**Worked example: marking up and signing a contract with PDF Viewer**

Suppose a user has a contract saved as a PDF and wants to review it, mark it up and sign it. The PDF Viewer plugin, listed on the Claude marketplace at claude.com/marketplace/plugins/pdf-viewer, is built for viewing, annotating, and signing PDFs in a live interactive viewer, and marking up contracts is one of its listed uses. One possible sequence uses three of the plugin's slash commands.

1. The user runs /open. This command opens a PDF in the interactive viewer, so the contract is now on display there.

2. Next comes /annotate, the command for collaborative annotation. Markup is proposed for the contract and reviewed together, and the process iterates, so a first round of proposed markup can be revised.

3. With the markup settled, the user runs /sign. This command places a signature image or an initials image on a PDF, so it serves whether the contract needs a full signature or only initials.

4. Finally, the user downloads the annotated copy of the contract.

The plugin's listing names other work of the same kind that can precede the download. Besides contract markup and signatures, a user can stamp approvals and fill forms with visual feedback.